**Q: We haven't hooked up Slack or a shared drive. That means the privacy-legal plugin from Anthropic won't work for us yet, right?**

That isn't the case. The practice profile template that the privacy-legal plugin's cold-start interview fills in tracks three integrations, and each has a fallback:

- **Document storage (Drive / SharePoint):** outputs are saved locally, and the policy-monitor sweep runs in direct-query mode only.
- **Slack:** breach and triage notifications are delivered inline instead of posted.
- **Scheduled tasks:** the policy-monitor sweep runs on demand only.

The policy-monitor sweep looks for places where practice has drifted from the written privacy policy. In direct-query mode you ask it whether the policy covers a given activity. To re-check integration status after connecting something, run:

```
/privacy-legal:cold-start-interview --check-integrations
```